The Lovable plugin for Claude includes 13 skills alongside the official Lovable MCP server. Its marketplace listing describes what they cover: launch pages, a CRM filled with lookalike customers, research and hiring trackers, plain-language answers from an app's live database, a workspace security review, root-cause fixes shipped live, and turning an idea, a spreadsheet or a Claude Design into a working app. According to the listing, every one of the skills asks before spending credits and before publishing.